The spring campaign is over at a garden-supply retailer, and Marcus, its operations engineer, is tidying up. He wants to file away the container of memories that the campaign's agent used, and he wonders whether the delete call is the only option he has.

It isn't. In the beta Memory Stores API of Claude Managed Agents for Amazon Bedrock, the container is a memory store, and archiving one has its own endpoint, separate from deletion. The request is a POST to the store's path with `/archive` appended:

```
POST /anthropic/v1/memory_stores/{memory_store_id}/archive
```

Deletion uses a different method and has no suffix:

```
DELETE /anthropic/v1/memory_stores/{memory_store_id}
```

Marcus puts the campaign store's ID in place of `{memory_store_id}` and sends the first request. In his cleanup script, archive and delete remain two distinct commands.